On May 7, 2026, Gagan Bhat of Anthropic spoke in the 11:00AM to 11:45AM slot at Anthropic's developer conference in San Francisco. The conference was Code w/ Claude 2026, and Bhat's session was listed as a workshop. Its subject was building on the Managed Agents platform, and it was titled "Ship your first Managed Agent."